**Q: Shared EFS profile. What's the blast radius of a ban, and can our promptable feature ride on it too?**

The blast radius is everyone on it. On Claude Platform, a non-promptable offering can place many end customers (the customers you offer Enterprise Frontier Safeguards, or EFS, to) under one shared user profile. A restriction or ban applied to that profile affects every end customer the profile covers.

Your promptable feature can't use it. Traffic from a promptable offering must stay off shared user profiles, and this holds even when the promptable and non-promptable offerings live inside the same product. Give each end customer of the promptable offering its own user profile, or two if that customer serves Claude to its own customers.